**Recovering from a hash mismatch on a memory edit**

When a guarded edit to a Claude Managed Agents memory store (beta cross-session agent storage) is not applied because the content changed after you read it, fetch the memory again and base the retry on what is stored now. The guard responsible is the `content_sha256` precondition, which lets an update through only while the stored and previously read hashes agree. In Python, for a memory `mem` in `store`:

```python
fresh = client.beta.memory_stores.memories.retrieve(mem.id, memory_store_id=store.id)
client.beta.memory_stores.memories.update(
    memory_id=mem.id,
    memory_store_id=store.id,
    content="CORRECTED: Always use 2-space indentation.",
    precondition={"type": "content_sha256", "content_sha256": fresh.content_sha256},
)
```